**Q: I raised `TASK_MAX_OUTPUT_LENGTH` so TaskOutput would return more from background tasks in Claude Code, but nothing changed. Did I set it wrong?**

The variable no longer does anything. Claude Code 2.1.277 (September 18, 2026) removed the TaskOutput tool, which was already deprecated. Since that release, Claude reads a background task's output file with the Read tool instead.

Two controls lost their effect along with the tool: `TASK_MAX_OUTPUT_LENGTH` and the `taskOutputMaxChars` setting. Switching from one to the other won't help on 2.1.277 or later, because neither has any effect. You can confirm your installed version with `claude --version`.